**The prefix property in Claude API prompt caching**

The prefix property is the condition to test when prompt caching misbehaves in a growing conversation on the Claude API. It holds when the prompt of request N appears, byte for byte and unchanged, at the start of request N+1. The cache is a prefix match on the rendered prompt, so one altered byte inside that shared region invalidates everything after it. Differences are legitimate in only one place, the end of the newer payload, where the latest turn was appended.